**Q: When isn't MCP elicitation enough?**

Anthropic's `build-mcp-app` skill lists four needs that elicitation, the spec-native option requiring zero UI code, does not cover. Each calls for an MCP app widget, an interactive component rendered inline in the chat:

- Picking from a large or searchable list, because elicitation has no scroll or search.
- Showing a visual preview before the user chooses.
- Displaying a chart, map or diff view.
- Showing live-updating progress.

By contrast, the skill says elicitation handles yes/no confirmations, short enums and flat forms, and that you should use it whenever it covers the need.